# Walkthrough: one public Go tool, one module from a company host

Suppose an agent in Claude Managed Agents (beta) needs `goimports` and a freshly tagged library. The library's module host is `go.example.com`, and its code is stored on `git.example.com`. The cloud environment uses `limited` networking, so outbound traffic is restricted.

The two modules follow different paths. `golang.org` is among the well-known public module hosts on a list Anthropic maintains, and `go.example.com` is not. For modules outside that list, `proxy.golang.org` hands back only versions it has cached, and `sum.golang.org` returns a 404, which keeps Go from adding the module to `go.sum`. (A version already in `go.sum` skips the checksum lookup.) The new tag is uncached, so both hosts go into `allowed_hosts`.

```python
environment = client.beta.environments.create(
    name="go-company-lib",
    config={
        "type": "cloud",
        "packages": {"go": ["golang.org/x/tools/cmd/goimports@latest"]},
        "networking": {
            "type": "limited",
            "allowed_hosts": ["go.example.com", "git.example.com"],
            "allow_package_managers": True,
        },
    },
)
```

In this Python SDK call, each host is a bare hostname. Wildcard patterns such as `*.example.com` are also accepted, but schemes, ports and paths must be left off. The field is `AllowedHosts` in C# and Go and `allowedHosts` in Java and PHP.

Only the public tool appears in `packages`. Entries there install before the agent has any chance to set `GOPRIVATE` or `GONOSUMDB`, so the library waits for the session. Before fetching it, the agent runs the following, and repeats it in every session:

```bash
go env -w GOPRIVATE=go.example.com
```

Several module hosts would be separated by commas. `GOPRIVATE` stops Go from verifying the module against `sum.golang.org`, which makes it appropriate only for a host the team trusts.